**Q: Since this runs on AWS, I figured I have to set up an S3 bucket before making a memory store, and that it gets mounted into the agent's sandbox. Which parameter takes the bucket name?**

There's no bucket for you to provide. For Managed Agents memory stores (named containers for agent memories) in the Claude API beta on Amazon Bedrock, the only backend type listed is `{"type": "managed"}`. With that backend, the service manages the memories itself. You supply no S3 bucket, and nothing is mounted in the sandbox.

The backend object has just the `type` field:

```json
{"name": "User Preferences", "backend": {"type": "managed"}}
```

Omitting `backend` or passing null when you call `POST /anthropic/v1/memory_stores` gives the same managed backend, and the backend can't be changed after creation.